**Is there a setting that controls what people can pull down from a remote machine in Claude Desktop? We use both SSH hosts and WSL.**

Yes, `remoteFileDownloads` covers both. It decides which files users can download to their device from an SSH host and from a Code session in WSL, and it takes `limited`, `all`, or `none`. In Claude Desktop's Linux configuration file, `/etc/claude-desktop/managed-settings.json`, it goes alongside your other settings:

```json
{
  "remoteFileDownloads": "limited"
}
```

You need Claude Desktop 5.1231.0 or later. Older versions don't read the value and offer no more than `limited` permits. Update all devices before deploying the key through device management, because on earlier Windows and Linux versions a profile or policy with this key can turn off other settings.